A user who says "call me", "text me when it's done" or "ring me if you get stuck" is making the kind of request that one Claude marketplace plugin component is described as handling. When the user asks in this way, it calls or texts the user's own phone. The component is callmemcp, part of the CallMeMCP Phone plugin.